Three seconds is the default time Claude Code allows for LLM gateway discovery at `/v1/models`. Since version 2.1.269, a longer wait can be set with `CLAUDE_CODE_GATEWAY_MODEL_DISCOVERY_TIMEOUT_MS`. A different limit concerns the Workflow tool, which caps how many agents run at once in a single run. For inference-bound fan-outs, the same release made it possible to raise that cap, within a range of 1–256, through the environment variable `CLAUDE_CODE_WORKFLOW_MAX_CONCURRENT_AGENTS`.